Mislabelling a first-pass merit read on an adverse claim is harmful in either direction, according to Anthropic's `/ip-legal:cease-desist` skill. Calling it privileged when it is not yields a discoverable admission that looks like a concession; failing to mark a memo that truly is privileged can waive that protection. Because the answer turns on the preparer and the subject, this skill in the claude-for-legal ip-legal plugin has Claude read the role under `## Who's using this`, check the matter type (trademark, copyright, patent, OSS or other) and insert a single privilege inheritance block.